**What "exists" means for denies and allows in srt**

Anthropic Sandbox Runtime (srt) applies different tests when deciding whether an entry with glob characters is also a literal path. For a deny, a symbolic link of that name counts as existing, and so does a path that cannot be looked at. Beneath a directory that cannot be searched when the command is wrapped, `/locked/*.pem` is thus also taken as the path it spells and denied. For an allow, the path has to be there as itself: if any component from the first one with such a character onward is a symbolic link, the entry is a pattern only.

```json
"denyRead": ["/locked/*.pem"]
```